**Attributing cost to parallel and nested agents**

When one Claude Code session runs several subagents in parallel, the session ID alone can't tell a gateway which agent generated which cost. Requests from agents spawned within the session therefore carry the requesting agent's identifier, to be used together with the session ID; other requests leave it out. For nested agents only, a second identifier names the agent that did the spawning. The first value arrives in `x-claude-code-agent-id` and the second in `x-claude-code-parent-agent-id`.